**A supervising attorney's questions about Claude-generated summaries**

*Do our lawyers have to score every summary before launch?*
Legal experts can evaluate summary quality, and they can also write the reference summaries that generated ones are compared against. Expert review is expensive and time-consuming at scale, however. Teams building legal summarization on the Claude API often apply it to a few summaries as a validation check before deploying to production.

*What other way is there to judge quality?*
One option is LLM-based grading. A large language model such as Claude reads each generated summary and evaluates it against a scoring rubric. The rubric can be tailored to the firm's needs and can assess factors such as accuracy, completeness and coherence.

*What happens if a summary contains a mistake?*
Errors could lead to legal liability for your organization or for your clients, and you should understand those implications before deploying. Provide disclaimers or legal notices that make two things clear: the summaries are generated by AI, and they should be reviewed by legal professionals.

*How long will we wait for results?*
A long document with a large number of tokens might require up to a minute for Claude to summarize. At a minute each, 600 long agreements handled one after another would take ten hours. For large collections, developers can send API calls to Claude in parallel so that the work finishes in a reasonable timeframe.

*Can the developers simply send everything at once?*
There is a ceiling. Anthropic's rate limits determine the maximum number of API calls that can be performed in parallel, so the developers should consult those limits when they choose how many requests to run together.